**Searching by the number the MES prints**

Plant staff look records up by the identifier their MES (manufacturing execution system) prints, and they need proof that this still works after keys are normalized. Three worked lookups supply it, covering format drift, a revision suffix, and case and whitespace, each finding its source row through the `_verbatim` columns. A run that read just one system has no alternate spelling, so those lookups and mismatch classes 2 to 5 are marked "not applicable: single-source run" with no made-up example. The requirement is part of the report from `data-consolidate` in Claude for Manufacturing.